Directions for one particular task go in the Claude chat where that task happens. Three other kinds of material have a different home within a Claude project: the general background of the project, the key guidelines, and the role Claude should play. That home is the project instructions. Keeping them brief leaves more room in the context window, which is Claude's working memory for a conversation and can't be enlarged for a plan.